**The `findings` list in a Claude Approvals policy**

The `findings` list in a Claude Approvals policy names the people who can close a finding by resolving its review thread. Claude Approvals is the GitHub check that reports who still has to approve a pull request. If the check doesn't pass after you resolve a thread, look at whether this list names you. You can close the finding in either of two ways: push a fix, or ask someone on the list to resolve the thread.